Same code, same prompts, two different scores: a developer reruns the small eval for her Claude-powered wine-pairing assistant and cannot tell which result to believe. Model outputs vary from run to run, and the remedy in the eval hill-climbing workflow (`/claude-api hillclimb`) is reps, meaning each prompt is repeated several times. Repetition tightens the estimate and pays off most on a small set or when the budget has room. The count is hers to pick; the workflow offers it and does not set it silently.

There is a limit. Her runner has Claude generate a tasting-notes index once and reuses it for every rep. Reps tighten only the noise they re-sample, so the variation from building that index stays untouched however many times the pairing prompts are repeated.